After checking the HIPAA Implementation Guide (https://trust.anthropic.com/resources), a company may learn that its Business Associate Agreement (BAA) coverage is independent of the Legacy Zero Data Retention (ZDR) that it holds. Its protected health information (PHI) workloads then belong in a separate organization with HIPAA readiness enabled. It also needs a new Claude Platform organization, discussed with the Anthropic account team before the terms are accepted, and that is the one that hosts the Enterprise Frontier Safeguards (EFS) beta.